**I'm fairly new to MCP. There are two or three files my client cares about, and I'd love to be told when they change instead of checking over and over. Is that possible?**

Yes, through subscriptions. In the Model Context Protocol (MCP) specification version 2026-07-28, your client sends a `subscriptions/listen` request and lists the URIs of the resources it wants to watch in `notifications.resourceSubscriptions`. That request results in a stream, and whenever one of the watched resources changes, the server delivers a `notifications/resources/updated` message on it. A server advertises support for these resource-specific updates through the optional `subscribe` feature of its `resources` capability, so look for `"subscribe": true` in what the server declares.